The Breezing connector lets Claude categorize crypto transactions inside Breezing, the crypto accounting software. Claude does this by assigning accounts taken from the user's own chart of accounts. Where the same pattern recurs, Claude can create a rule and apply it. The connector also allows Claude to group trades and internal transfers.